Current quotes and past price series for any ticker, whether a stock, an ETF, a mutual fund, an option, a currency pair, a commodity or a global index, are available in Claude through one marketplace plugin. That plugin is the Alpha Vantage MCP Server. According to its entry in the Claude marketplace, major global exchanges license it, and the entry ties that licensing to institutional-grade accuracy.